**Three hosts, three verdicts: sorting MCP tunnel installs before a config change**

Suppose a team runs three MCP tunnels in Claude Enterprise, each on its own Docker Compose host, and wants to edit `config/` on all of them. The no-gap procedure keeps a host serving by running a second Compose project next to the first one. It is allowed only when four conditions all hold, so the team checks each host.

| Condition | Host A | Host B | Host C |
|---|---|---|---|
| Tunnel is below its tunnel client limit | Yes | Yes | Yes |
| Services are limited to `setup`, `mcp-proxy` and `tunnel-client` | Yes | Yes | Yes |
| No `name`, `networks`, `ports`, `container_name` or named volume | Yes | No, it has a named volume | Yes |
| MCP servers stay off the first project's Docker network | Yes | Yes | No |

**Host A** passes every row and can use the no-gap procedure. A fourth service in its `docker-compose.yaml` would have changed that verdict.

**Host B** fails on a single entry. One of the five listed items is enough, and a `ports` or `container_name` line would have disqualified it just as the volume does.

**Host C** has a clean `docker-compose.yaml` and still fails. The new project gets a Docker network of its own, so MCP servers that use the first project's network rule the method out. This row and the client limit row cannot be settled by reading the file's services and settings alone.

Hosts B and C take the ordinary deploy, run in the install's deployment directory:

```bash
docker compose stop tunnel-client &&
  docker compose up -d --force-recreate mcp-proxy tunnel-client &&
  sleep 5 && docker compose logs mcp-proxy
```

Both hosts have a gap. They accept no new requests until the open calls end and the new tunnel client connects.